A wholesale florist asks its ordering-assistant vendor to erase the details on its customer record but keeps the subscription. The developer hopes to make a fresh record and swap it into the florist's existing Claude Platform workspace.

No such swap exists. A workspace's attached user profile, the `uprof_` record for an end customer, can't be changed, and files and other data don't move between workspaces. The replacement starts with a new user profile and a new workspace set up for it, with the florist's requests moved there. If you offer the florist zero data retention (ZDR), review Anthropic's rules on replacing a user profile first.

Then retire the old side: take out what you still need, delete what must be erased, archive each old workspace, and call `DELETE /v1/user_profiles/{id}`. Neither the archive nor the delete can be undone.